**Deny-by-default CSP in MCP Apps**

The deny-by-default CSP (Content Security Policy) configuration applies to the secure iframe in which an MCP App's UI resource is rendered. An MCP App is an interactive UI built on Model Context Protocol tools and resources. Because of this policy, an app that has CSS and JS assets has to handle them in one of two ways: configure CSP, or bundle the assets into the HTML itself with a tool like `vite-plugin-singlefile`.